**The effort parameter comes before a model switch**

The effort parameter on the Claude API, sent as `output_config.effort`, scales how deeply a model thinks and how deep its tool calling goes, while the model itself stays the same. When the goal is lower cost, run a sweep over effort levels (the same sample requests measured at each level) before considering a different model. This applies only to models that expose an effort parameter, so confirm support for the target model first.